The owner of a sailing route planner on `claude-opus-5-5` wants one log line per reply stating whether the Claude API used all of the earlier reasoning that was sent back. Reading replies for signs of forgetfulness has not settled the question.

The response can report this itself. Add the beta header `anthropic-beta: thinking-binding-controls-2026-08-01` to the request, and a response from a model that supports thinking includes an array named `input_transformations`, placed beside `usage`. The array comes back empty when no thinking block was dropped and no invalid block was let through to Claude. Otherwise each entry gives a `type`, a `path`, and a `reason`.

An empty array has one blind spot. Code that sends no thinking back loses reasoning without leaving an entry, so the planner should also check that its requests hold `thinking` blocks.